Forty turns into drafting an episode, a podcast-scripting tool on `claude-sonnet-5-6` learns that the producer has cut the running time. The developer sees two poor options: rewrite the system prompt and lose the prompt cache, or slip the note into the user's text, where it is only ordinary user content.

The Messages API has a third option, the mid-conversation system message. It is appended to `messages` where the new rule becomes relevant:

```json
[
  {"role": "user", "content": "Draft the closing segment."},
  {"role": "system", "content": [
    {"type": "text", "text": "The episode is now 20 minutes. Keep segments short."}
  ]}
]
```

Everything before that entry is unchanged, so the next request still reads the earlier prefix from cache. `claude-sonnet-5-6`, one of the models that support the feature, applies the text as a system instruction. Editing the top-level `system` field would have invalidated the cache for everything following it.